`/revenue-report`, a command in the Windsor.ai for Finance plugin for Claude, produces weekly figures for gross revenue, refunds and net revenue, set against the previous period. It draws on Stripe, PayPal, Braintree, Chargebee, QuickBooks or Xero.

```
/revenue-report
```